**`POST /v1/messages/batches/{message_batch_id}/cancel`**

In the Claude API's beta Message Batches API, `POST /v1/messages/batches/{message_batch_id}/cancel` cancels the Message Batch named by `message_batch_id`. A batch may be canceled at any time before its processing ends. After cancellation is initiated, the batch enters a `canceling` state. While it is in that state, the system may complete any in-progress, non-interruptible requests before it finalizes the cancellation.

```
POST /v1/messages/batches/{message_batch_id}/cancel
```